**`TRACEPARENT` and `TRACESTATE`**

`TRACEPARENT` and `TRACESTATE` are environment variables that Claude Code began reading in version 2.1.110, released April 15, 2026. The change applied to SDK sessions and headless sessions. Claude Code took the two values from the environment for distributed trace linking, which connects a session's activity to a wider trace.